Some Macs at Arjun's design school lack Company Portal, which Claude Desktop's Microsoft Entra sign-in relies on there. He wants those instructors to finish signing in some other way.

In Claude Desktop on third-party (3P), the boolean `browserFallback` in the `inferenceIdpOidc` object (since version 2.7032.0) covers this. With `inferenceIdpAuthFlow` set to `broker`, sign-in continues in the system browser if the OS broker is missing or reports a fault.

```json
{
  "inferenceIdpAuthFlow": "broker",
  "inferenceIdpOidc": {
    "clientId": "<client-id>",
    "issuer": "https://login.microsoftonline.com/{tenant-id}/v2.0",
    "browserFallback": true
  }
}
```

Arjun registers the redirect URIs of both flows and leaves `resource` unset. After a fallback, the app stores any refresh token that the identity provider returns. A Conditional Access policy that checks the device can still refuse the browser sign-in.